Stripping `tool_reference` blocks from an async tool result in the Claude Messages API can leave it empty, and the next step differs by result type. An emptied late result that ends the call needs brief text in `content` about the outcome. An emptied progress update is dropped, and if its `user` message then has nothing in it, skip that request and wait for the call's next result. These steps clear the 400 error ``a `tool_result` that holds a `tool_reference` block``.